Claude API refusals are not HTTP errors. A refusal, which is the result of a safety classifier declining a request, can end the response before anything is generated or after some output exists, and the status code is 200 in both cases. Error handlers don't see it, and automatic retries don't fire for it. The app itself has to detect each one, by looking for `stop_reason` set to `refusal`.